**Q: When I ask Claude about someone's donations through the Blackbaud connector, should I leave the dates open, or narrow it down somehow?**

Narrow it down. Gift history requests to the Blackbaud connector should state a time period, and this sort of analysis works well with timeframes of 1–3 years. It also helps to name the details you want back. Here is a request that does both:

```
What are the details of John Doe's donations over the past year? Include amounts, dates, and campaigns.
```

That wording gives Claude the donor's name, a one-year window, and the fields to retrieve from Raiser's Edge NXT. To look further back, change the window to the past two or three years.